**Q: Sanity check on a count. I've got 19 models written down for the advisor tool on Google Cloud's Anthropic-managed offering. Correct?**

You have one too many. Claude Models on Google Cloud (Anthropic managed) lists 18 models for the advisor tool, the beta feature in which an executor model consults an advisor model, all through the Messages API:

- **Fable (3):** Claude Fable 5.2, 5.1 and 5
- **Mythos (3):** Claude Mythos 5.2, 5.1 and 5
- **Opus (6):** Claude Opus 5.6, 5.5, 5, 4.8, 4.7 and 4.6
- **Sonnet (4):** Claude Sonnet 5.6, 5.5, 5 and 4.6
- **Haiku (2):** Claude Haiku 5.5 and 4.5

Check whether Claude Mythos Preview is in your notes. The Claude API lists it for the advisor tool, bringing that list to 19, and the Google Cloud platform does not.